# Worked Example: Hook Recommendations for a TypeScript Project

A developer who uses the claude-code-setup plugin (from anthropics/claude-plugins-official) asks Claude Code, "what hooks should I use?" The plugin's claude-automation-recommender skill scans the codebase. It is read-only, so it analyzes the project without modifying files. Hooks, the subject of the question, are commands that run automatically in response to Claude Code events.

Suppose the project contains `.prettierrc`, `eslint.config.js`, `tsconfig.json`, a `__tests__/` directory, a `.env` file and `package-lock.json`, and has no `.claude/` directory. The skill's detection-to-recommendation quick reference gives a candidate hook for each finding:

| Found in the project | Hook that the quick reference pairs with it |
|---|---|
| Prettier config (`.prettierrc`) | Auto-format on Edit/Write |
| ESLint config (`eslint.config.js`) | Auto-lint on Edit/Write |
| `tsconfig.json` | Type-check on Edit |
| Test directory (`__tests__/`) | Run related tests on Edit |
| `.env` file | Block `.env` edits |
| Lock file (`package-lock.json`) | Block lock file edits |

The first four rows act on code that Claude edits, while the last two stop Claude from editing certain files. Had the project held a Ruff or Black config, the same table would have pointed to a hook that auto-formats Python. These rows are candidates, and the plugin's README says that Claude recommends the top 1-2 automations in each category.

Placement is the remaining question. According to the skill's hooks reference, hook configurations go in `.claude/settings.json`:

```
.claude/
└── settings.json  ← Hook configurations here
```

Because this project lacks a `.claude/` directory, the skill tells Claude to recommend creating it.